Two optional settings go missing from the customer turns of a PHP tool-rental chatbot that uses Claude's beta messages. The code passes them when building every turn, and an import for one setting's enum no longer resolves either.

Claude's PHP SDK for API version `2026-10-21` gives each beta role its own class in `Anthropic\Beta\Messages`, and `clearAt` and `outputConfig` exist on just one of them, `BetaSystemMessageParam`. `BetaMessageParam::with()` still returns the class for the given `role`, but it drops both values when the role is user or assistant. A message that needs either setting has to be a `BetaSystemMessageParam`. The enum followed the field to that class:

```php
// Before
use Anthropic\Beta\Messages\BetaMessageParam\ClearAt;

// After
use Anthropic\Beta\Messages\BetaSystemMessageParam\ClearAt;
```